# Decision guide: which setting stops provider review requests in Claude Desktop?

On an LLM gateway, Claude Desktop sessions can ask the model provider to review Claude's actions. Two settings affect this: **Server-side Auto mode checks** (`inferenceGatewayAutoModeServerChecks`) and **Allow Auto mode** (`autoModeEnabled`).

**Is it after February 16, 2027?** Claude Code's built-in safety check ends for all organizations that day. Turning off **Server-side Auto mode checks** is then no longer sufficient: Claude Desktop 19.9903.1 or later asks for the review regardless, apart from the review of shell commands in **Manual** mode. The setting is deprecated in favor of `autoModeEnabled`.

**Will you keep Auto mode allowed after that date?** Expect requests from these sessions:

* Sessions in Auto mode
* Code sessions in **Plan** mode
* Sessions in other modes, such as **Manual**, when Claude can act in a browser or the preview pane

Your gateway and your provider get session details with each request, including folder paths and a user name, in the `safeguards` field.

**Can you give up Auto mode?** Set `autoModeEnabled` to `false`, which removes it from both tabs. After each user quits and reopens Claude Desktop, Code sessions send no such requests. For the Claude tab to stop too, **Server-side Auto mode checks** must also be off.

**Does a Claude apps gateway configure the devices?** That gateway server, included with Claude Code, offers no way to turn **Server-side Auto mode checks** off. Omit the key entirely, since a `desktop` block that holds it keeps the gateway from starting and a copy in a device's managed profile has no effect. Your option is `autoModeEnabled` set to `false` in the `desktop` block of every policy that serves the devices, and it applies to everyone those policies serve. On Claude Desktop 19.28495.1 or later, Claude tab sessions in **Manual** mode continue to request the review.